Where do the agents in a workflow run come from? In Claude Managed Agents (beta), a run is the server's background execution of an agent-written program, and it draws on two pools. One holds agents the program defines itself, permitted while `workflows.inline_agents` is enabled. The other holds up to 20 existing agents listed in `workflows.predefined_agents`, written in the entry forms that `subagents.predefined_agents` uses. Being on the roster for direct delegation does not place an agent in either pool. These settings exist on `multiagent_20261001`, not on Amazon Bedrock's `coordinator` type.